Portfolio-rebalance-review, a skill in Anthropic's Claude for Financial Advisors plugin, notes that the analytics platform's analyses carry an advisor-level fee preference, which affects the platform's net figures. Claude is instructed to state that preference in the Data Note beside the figures and to note where it differs from the net-of-fees basis used by Step 1's performance. The skill never writes the preference, because changing it is a billing action and out of scope.